Rashid administers developer tooling for an engineering department. He maintains a wiki page asking everyone to configure Claude Code the same way, and few people follow it. Some engineers also run Claude Code in cloud sessions, on machines other than their own.

Managed settings are Claude Code's scope for security policy and compliance requirements. They can come from three sources: a `managed-settings.json` file, an MDM policy, or server-managed settings from the claude.ai console. They apply to every project on every machine the organization deploys them to, or that a person signs in to with their organization account.

The choice of source matters for Rashid's cloud users. Only server-managed settings reach a cloud session. A `managed-settings.json` file or an MDM policy does not, so he delivers the policy from the claude.ai console to cover those sessions.